Lucia runs a small travel booking service that AI assistants reach over the Model Context Protocol (MCP). Sometimes a request arrives without a detail only the traveler knows, such as which of two airports they prefer. Her workaround is to guess, and the guesses are often wrong.

Elicitation is the feature meant for this. In the MCP specification version 2026-07-28, Elicitation covers server requests for additional information from users. It runs in the opposite direction from Resources, Prompts and Tools, which servers offer to clients: Elicitation is something a client, the connector inside the LLM application, offers to a server. Lucia's server can use it to ask the traveler about the airport. One condition matters: clients *may* offer Elicitation, so she cannot assume that every client calling her server provides it.